**Zoom RTMS audio parameters**

The audio parameters of Zoom RTMS are six numeric fields, as listed in the manual WebSocket example of the partner-built Zoom plugin (anthropics/knowledge-work-plugins). `content_type` selects RTP or raw audio, `sample_rate` ranges from 8kHz to 48kHz, and `channel` selects mono or stereo, with stereo available only for OPUS. `codec` picks the encoding, `data_opt` picks a mixed stream or multiple streams, and `send_rate` is the chunk size in milliseconds, which must be a multiple of 20.

```javascript
{
  content_type: 2,     // 1=RTP, 2=RAW_AUDIO
  sample_rate: 1,      // 0=8kHz, 1=16kHz, 2=32kHz, 3=48kHz
  channel: 1,          // 1=Mono, 2=Stereo (OPUS only)
  codec: 1,            // 1=L16, 2=G.711, 3=G.722, 4=OPUS
  data_opt: 1,         // 1=Mixed, 2=Multi-streams
  send_rate: 20        // Chunk size in ms (multiple of 20)
}
```